# Narrowing Claude Compliance API Queries by Organization and by User

Records in the Claude Compliance API can be narrowed along two lines: the organization they belong to and the user behind them. The directory endpoints supply the values. List organizations yields a `uuid` for each organization, and List organization users yields a `user_...` ID for each member. The filters that accept these values differ by endpoint.

| Endpoint | Organization filter | User filter |
| --- | --- | --- |
| Activity Feed | `organization_ids[]` | `actor_ids[]` |
| Chats and messages | `organization_ids[]` | `user_ids[]` |
| Remote session list | `organization_ids[]` | `user_ids[]` |
| Local session list | None | None |

Only the Activity Feed uses the name `actor_ids[]`, yet it takes the same `user_...` identifiers as `user_ids[]`. Local sessions cannot be filtered by user in the request, so a client attributes them by reading `user.id` from each session object.

The organization filter is lenient about format and accepts either the `uuid` or the `org_`-prefixed form. Response fields need more care. On Activity Feed, chat, and project records, `organization_id` is `org_`-prefixed, the form that most other Anthropic APIs use, and chat and project records deprecate it in favor of `organization_uuid`. The Effective organization settings response is the exception, since its `organization_id` is the bare UUID.

A typical eDiscovery (electronic discovery) flow depends on these identifiers. It begins by listing the users of one or more organizations, matches them against records kept outside Claude, and sends the resulting IDs into chat and project queries.